A journalism student has the transcript of a recorded talk in a Python variable and wants Claude to suggest questions for the speaker, but he doesn't know what the request should contain. The Claude Cookbook Deepgram notebook, published April 10, 2024, does it with one call to `client.messages.create` in the Anthropic Python SDK. The call takes four arguments: `model="claude-opus-5-5"`, `max_tokens=1000`, a `system` string describing the task, and `messages`, a list holding the transcript as one user message.

```python
import anthropic

client = anthropic.Anthropic()  # key defaults to ANTHROPIC_API_KEY
formatted_messages = [{"role": "user", "content": message_text}]

response = client.messages.create(
    model="claude-opus-5-5",
    max_tokens=1000,
    system="Your task is to generate a series of thoughtful, open-ended questions for an interview based on the given context.",
    messages=formatted_messages,
)
```

The `system` text shown is the first sentence of the notebook's prompt. The generated questions arrive in the text blocks of `response.content`.